**`rateChatsEnabled`**

`rateChatsEnabled` set to `false` removes the reply rating buttons (**Good response** and **Bad response**) in Claude Desktop 20.10192.0 or later on third-party (3P):

```json
{
  "rateChatsEnabled": false
}
```

Update devices first, because an earlier version doesn't recognize the key. In any version, setting `otlpDesktopLogLevel` to `off` also removes the buttons, but it stops all of the desktop application's own events too.